An architect at a travel-booking firm is drawing a diagram of who guards what for an agent that runs fare-analysis scripts on the firm's servers. He has penciled Anthropic in beside "checks our container image" and "cleans up old tool output".

Those labels need to change. In Claude Managed Agents (beta), a `self_hosted` environment executes tools on infrastructure the operator controls, and the worker connects outbound only. Three things are beyond Anthropic's reach there:

1. Verifying your image or your supply chain.
2. Sandboxing tool execution inside your container.
3. Enforcing retention once tool output has reached your infrastructure.

The firm's name goes in those boxes. It vets what goes into the image, hardens the container, gives the tool process least privilege, and sets its own log retention and redaction.